**Q: My installed Claude Code plugin has a hooks module plus other parts. When my admin enables `allowManagedModsOnly`, what survives?**

Only the hooks module stays out, so no hook, tool or command of that module joins the session. The built-in `sec-default` plugin, which enforces the option, continues your plugin past the user tier (where plugins a person installs sit) with `provides.modules` emptied. Its other parts load unless the organization's prepended or appended mods refuse or narrow it; a person's mods are not asked.

The module's top-level code still runs once, in the closed context every hooks module is evaluated in, but no call on `$`, the object through which a module touches anything, is served. A plugin in a dev-mods folder is the exception: it is refused whole.